An on-call engineer notices that the alert for a Claude Code session host shutting down has been silent since an update, even though hosts have clearly exited. The alert works by matching text in the logs.

Claude Code 2.1.345 (December 10, 2026) changed self-hosted runner log lines that alerts may match. The strings to look for are these:

```
account workload drained
RefreshToken call:
IssueSessionToken call:
```

The first, `account workload drained`, appears when a runner exits, so it is the one for her shutdown alert. The other two, `RefreshToken call:` and `IssueSessionToken call:`, were also named as text that alerts should look for. She should update her log-matching rules to these exact strings for runners on 2.1.345 or later.